**When a Claude Code mod needs a types file**

Two things make a types file mandatory for a Claude Code mod: using `$.state`, or adding a namespace to the mods API. The file then declares the `PluginState` values along with whatever namespace was added. An author can choose its location by setting `types` in the plugin manifest. With no other path named there, the location is `types/index.d.ts`, but a manifest can omit `types` only on Claude Code v2.1.299 or later.